The MCP Tasks and Events Working Group does its specification work through SEPs, the numbered proposals for the Model Context Protocol (MCP) specification. These SEPs define four things: the trigger/callback mechanism, the subscription lifecycle, delivery semantics, and event ordering guarantees. The group's events specification is SEP-3415: Events Extension, which sits alongside its separate Tasks specification, SEP-2663: Tasks Extension.